Working out what one colleague's direct messages with Claude in Slack cost, an IT specialist named Ben pasted her claude.ai user ID into the Slack user filter and got nothing useful.

Claude in Slack is called Claude Tag, and the legacy `GET /v1/organizations/analytics/user_cost_report` endpoint (Claude Enterprise, `read:analytics` scope) has two filters for it. `claude_tag_user_ids[]` expects Slack user IDs such as `U0123ABCDEF`, not claude.ai user IDs. It never matches usage outside Claude Tag, or Claude Tag usage that isn't attributed to a single user. `claude_tag_categories[]` selects spend categories: `dm`, `engaged`, `monitoring`, `proactive` or `scheduled`. Usage without a category never matches.

```
GET /v1/organizations/analytics/user_cost_report?starting_at=2026-03-01T00:00:00Z&claude_tag_user_ids[]=U0123ABCDEF&claude_tag_categories[]=dm
```

This report includes direct messages only for members who have connected a Claude account.